Kwame, a systems administrator, is adding the Claude desktop app (beta on Linux) to a Debian workstation. The signing key downloaded without complaint, but checking it with `gpg --show-keys` returns `Permission denied`. He considers ignoring that, since he runs apt with `sudo` anyway.

Ignoring it would break the install from Anthropic's apt repository. The error means the system saved the key so that only root can read it. Apt reads the key as a non-root user, so `apt update` would fail with `is not signed`.

He makes the key readable by all users, then repeats the check:

```bash
sudo chmod a+r /usr/share/keyrings/claude-desktop-archive-keyring.asc
gpg --show-keys /usr/share/keyrings/claude-desktop-archive-keyring.asc
```

This time gpg should print a single fingerprint, `31DDDE24DDFAB679F42D7BD2BAA929FF1A7ECACE`, and Kwame can go on to register the repository.